**Q: I want the best possible output from Claude Fable 5.2, so I was going to set effort to `max` in production. Any reason not to?**

Speed and token use are the reasons. At `max`, Claude Fable 5.2 turns are slow and consume many more tokens than at `xhigh`, the level just below it.

`max` has two intended uses: measuring the model's ceiling, and the rare task where neither time nor tokens matter. It makes the most sense for open-ended problems, with scientific discovery and mathematics as typical examples. For ordinary production traffic, start at `high`, the default on the Claude API, and change levels based on your own evals.